Too much chat, redundant polling of state and a failure to relocate after veins are the weaknesses of the default agent, and a tuned `system` prompt is the remedy. Finding diamonds at all is not the hard part. Starting at y=-40 with spare materials and an iron pickaxe, Claude is said to collect them with nothing in `system`, on its knowledge of Minecraft. What competitors fight over is diamonds per token within 5 minutes. These claims come from the README of Anthropic's Agent Battle workshop.